**When a request counts as using async tools**

An engineer on a travel booking bot is puzzled. His latest request to the Claude Messages API contains no unfinished fare search, yet it gets an error about async tools. He assumed those rules applied only while something was in progress.

A Messages API request uses async tools if it has any one of three things:

- the wait tool
- a running result, which is a `tool_result` block with `status: "running"`
- a late result, which is a `tool_result` that follows an earlier result of the same call

One is enough. His `tools` array still declares the wait tool, so the request qualifies even with no search pending. A history that holds a running or late result from an earlier fare search would qualify too. When he diagnoses such an error, he checks both `tools` and the whole of `messages`.